**What's the exact module path for building Anthropic's `ant` CLI with the Go toolchain? I guessed `github.com/anthropics/ant`.**

The repository is called `anthropic-cli`, and the path includes both `v2` and `cmd/ant`. This command installs `ant`, the Claude API's command-line tool, from source:

```bash
go install github.com/anthropics/anthropic-cli/v2/cmd/ant@latest
```

Two conditions apply. Your Go version has to be 1.26.11 or later. And the compiled binary goes into `$(go env GOPATH)/bin`, which your shell needs on its `PATH` in order to find `ant`. When that directory isn't listed there yet, append it:

```bash
export PATH="$PATH:$(go env GOPATH)/bin"
```

If the directory is already on `PATH`, skip the second command.